**A colleague told me the commerce-builder plugin is kept in its own repository, apart from the commerce agents code. Is that so?**

No, it lives inside the same repository. The commerce-builder plugin for Claude Code is in the `plugins/commerce-builder/` folder of anthropics/commerce-agents, the public reference for commerce agents on Claude, next to the shopping agent, the merchant agent and the four vertical examples. The plugin consists of six skills and four commands. The file `.claude-plugin/marketplace.json` in that repository points at the plugin's folder. The repository's CLAUDE.md, which is written for agents working in the repo, counts commerce-builder plugin users among its readers.